**Q: So I lowered a workspace's rate limit a few minutes ago, got a 200 back, and traffic still looks the same as before. Did something fail?**

Not necessarily. Changes made with the Claude API's Set Workspace Rate Limits endpoint take effect within about an hour, so a few minutes may be too early to see a difference. The endpoint is:

```
POST /v1/organizations/workspaces/{workspace_id}/rate_limits/{rate_limit_id}
```

Its response shows the targeted rate-limit group's entry with your request already applied, which tells you what was recorded but not that enforcement has begun. The same window of about an hour covers both setting an override with an integer `value` and clearing one with `null`. If you need a workspace limit in force by a particular time, send the request about an hour ahead.